**Can I use `jj` as Escape in Claude Code's vim mode?**

*Longtime vim user. I leave insert mode with `jj`, and I also rely on `s` and `S`. Does Claude Code's vim mode handle either?*

It handles both on recent enough versions. Claude Code 2.1.208 (July 14, 2026) added the `vimInsertModeRemaps` setting, which maps two-key insert-mode sequences such as `jj` to Escape in vim mode. The substitute commands came next: 2.1.211 (July 15, 2026) changed `s` (substitute character) and `S` (substitute line) to work in NORMAL mode, matching vim's behavior. You need 2.1.208 for the remap setting and 2.1.211 to have both, and `claude --version` shows what you are running.